**`alwaysLoad: false` in Claude Code cloud sessions**

`alwaysLoad: false` is a setting in an MCP (Model Context Protocol) server's config. Claude Code 2.1.288, released October 2, 2026, improved how cloud sessions treat a stdio MCP server configured this way: the first turn of a new conversation no longer waited for it. The improvement was reported for cloud sessions and stdio servers specifically.